The AWS resources for the Canopy app, namely API Gateway, Lambda, DynamoDB and S3/CloudFront, are declared in one CDK stack file, `canopy-stack.ts` under `infrastructure/lib/`, and the CDK app starts from `bin/canopy.ts`. End-to-end coverage comes from two Playwright specs in `e2e/`, `api.spec.ts` and `app.spec.ts`. Shared strict, ES2022 TypeScript settings sit in the root-level `tsconfig.base.json`, beside `claude-progress.txt` and `tests.json`. These placements come from the monorepo layout in `prompts/canopy/BUILD_PLAN.md`, the Canopy build plan in Anthropic's archived riv2025-long-horizon-coding-agent-demo repository.